# How to Draft Writing in Your Own Voice with Claude

Claude, Anthropic's AI assistant for life and work, is built to be a thinking partner rather than a simple chatbot. Creative and collaborative writing is one of its text processing tasks, alongside summarization, search, Q&A and coding. These steps apply to social media posts, professional emails and complex reports.

1. **Choose where to write.** The Claude apps run on web, desktop and mobile, and every plan type includes them: Free, Pro, Max, Ultra, Team and Enterprise. If the draft already lives in Word or Outlook, Claude for Microsoft 365 puts Claude in a sidebar, so you draft and edit inside the open document. The same sidebar is available in Excel and PowerPoint.

2. **State the tone.** Claude is designed to be steerable, meaning that it takes direction on personality, tone and behavior. Try: "Write this update in a warm, direct tone with short paragraphs."

3. **Iterate on structure.** Ask Claude to move the conclusion to the top or to split a long section.

4. **Iterate on clarity.** Point to sentences that sound unlike you and explain how you would say them. Repeat until your voice comes through.

5. **Continue elsewhere.** In the Claude apps, conversations, projects, memory and preferences sync across all devices when you are signed in, so a draft begun at your desk can be finished on your phone. With Claude for Microsoft 365, you can carry context from one app to the next, for example from an analysis in Excel to a report in Word.